**Q: `helm upgrade` on the `cma` release gets refused, though the server chart upgrades fine. Self-hosted Claude Managed Agents on Kubernetes. What should I check?**

Look for a `release` line in `cma-values.yaml`. Both Helm charts in the release archive, `cma-server` and `cma-sandboxes`, refuse `helm upgrade` when their values lack it, and each chart has its own values file. Setting it for the server does not cover the sandboxes.

Copy the line from `cma-server-values.yaml` into `cma-values.yaml`:

```yaml
release: 1.2.3
```

Here `1.2.3` stands for your release's version, the one that follows the `v` in the archive's name and that you used as the image tag. The best time to add the line is when you first write the sandboxes' values file, before running `helm install`.